Office add-in sessions belong to the Compliance API's local session endpoints, `/v1/compliance/apps/sessions/local`, even when the add-in runs in a Microsoft 365 web app or a Google app. Their `product_surface` product identifiers are `office_agents/excel`, `office_agents/powerpoint`, `office_agents/word` or `office_agents/outlook` for Claude for Microsoft 365 (stable coverage), and `office_agents/google_docs`, `office_agents/google_sheets` or `office_agents/google_slides` for the Google add-ins (beta coverage). Access is for Claude Enterprise organizations only.